Claude Code theming, which uses mods to restyle the Code tab, was described as available now in the Claude desktop app when Anthropic posted the changelog entry "Theme Claude Code on desktop". One part of it has a version requirement: changing colors needs Claude Code 2.1.324 or later.